Someone editing a docstring in the Anthropic SDK for Python may run into older reStructuredText markup: a `:param x:` field, a `.. warning::` directive, a double-backtick literal, or a role such as `:class:`, `:func:` or `:meth:`. In that docstring, the markup gets converted to Markdown. Docstrings that aren't being touched are left alone to avoid churn, and none of these constructs are to be written in new text. The instruction comes from `CLAUDE.md`, the repository's contributor guide.